A head of fixed income research is writing onboarding notes and wants new hires to understand the order in which an automated swap curve review does its work.

The `/analyze-swap-curve` command in the LSEG Financial Analytics Plugin, a partner-built plugin in the anthropics/financial-services GitHub repository, follows six steps:

1. Gather input: the currency, plus an optional index and valuation date.
2. Discover swap templates with `ir_swap` in list mode.
3. Build the swap curve with `ir_swap` in price mode.
4. Overlay the government curve with `interest_rate_curve`.
5. Decompose real rates with `inflation_curve`.
6. Synthesize curve strategy views, including curve metrics and trade recommendations.

Later steps use earlier results. The swap rates from step three are what the government yields in step four and the inflation breakevens in step five are subtracted from.